The `hooks` key in a Claude Code subagent's YAML frontmatter is where a `PreToolUse` hook is declared. In the `db-reader` example, the hook matches the `Bash` tool and runs a validation script as a `command` hook:

```yaml
---
name: db-reader
description: Execute read-only database queries. Use when analyzing data or generating reports.
tools: Bash
hooks:
  PreToolUse:
    - matcher: "Bash"
      hooks:
        - type: command
          command: "./scripts/validate-readonly-query.sh"
---
```

This hook stops only commands with common SQL write keywords, and other writes get through. Connect the subagent with a read-only database user.